**Claude Console API keys: where to run the program**

A Claude Console API key counts as another organization's credential in Claude Code cloud sessions, so some calls made with it fail in Anthropic-hosted sessions with **None** or **Limited** network access, starting the week of December 14, 2026. You can keep using the key by running the program somewhere else: on your machine, in CI, or on your servers. If the program has to run in the session, allow API keys from other organizations instead.